**Leaving a long conversation running when it hasn't been saved**

After two hours of refactoring a billing module with Claude Code, Tomás wants the work to continue without occupying his terminal. His attempt to turn it into a background session stops with `Can't move to the background. This session isn't fully saved to disk`.

The transcript, which is the conversation's record on disk, has not been written completely. Recovery in Claude Code takes four steps, in this order:

1. Run `/export` to keep a copy of the conversation.
2. Fix the transcript writes that are failing.
3. Run `/compact`, which saves a summary of the conversation.
4. Move the session to the background.

Tomás exports first, so he holds his own copy before touching anything else. He runs `/compact` only after the write problem is fixed, and then retries the move.